# Worked example: two turns, two modes, one session

Anthropic's Python orchestration mode example for the Claude API defines a class, `ModeAgent`, whose agent loop can be switched between two behaviors. With the mode on, the model fans substantive work out to parallel subagents through a tool called Workflow by default. With it off, that tool returns to per-request opt-in. The switch is delivered through mid-conversation system messages (messages with role `system` placed after a user turn), which require a supporting model and platform. `MODEL` is `"claude-opus-5-6"`.

```python
if __name__ == "__main__":
    task = (
        sys.argv[1]
        if len(sys.argv) > 1
        else "Explore the current directory, then give a thorough review: what it does, "
        "code-quality issues, and concrete improvements."
    )
    agent = ModeAgent(MODEL)
    print(agent.turn(task))
    agent.set_mode(False)
    print(agent.turn("Briefly summarize what you found above, no fan-out needed."))
```

**Choosing the task.** A command-line argument, if present, becomes `task`. Running the script bare produces the default request, a thorough review of the current directory that covers its purpose, its code-quality issues and concrete improvements.

**Turn one.** The constructor's `mode_on` parameter defaults to `True`, so `ModeAgent(MODEL)` begins with orchestration active. The first `turn` call appends the user's task and then a system message with the full mode text.

**The switch.** `agent.set_mode(False)` sends no request. It marks an exit notice as pending, and the notice travels with the next user turn.

**Turn two.** The same `agent` object, still holding the earlier messages, receives the summary request with the mode off.

An active mode does not mean that every message triggers subagents. The mode reminder tells `claude-opus-5-6` to handle trivial or conversational requests solo, so such a request in turn one would be expected to get an answer with no fan-out.